Old spend limits and settings don't carry over when Claude Code is restored for a Console organization whose Claude Code workspace was archived. Anthropic support turns Claude Code back on at an admin's request. A user then signs in using the option that creates an API key, and the first such sign-in produces a new Claude Code workspace. An admin has to configure its spend limits and other settings anew. This sequence clears the error "Claude Code has been disabled for your organization".